**Q: I just finished the Delegation and Diligence lesson in Claude Academy's AI Fluency for Creative Work course. How can I test whether my choices about using AI hold up?**

The lesson offers two reflection questions for this. The first concerns Delegation, your decisions about what to hand to AI: if a peer challenged one of those calls, would you be able to defend it? The second concerns Diligence, the Creation, Transparency and Deployment checks that help you delegate responsibly. Notice which check you were tempted to skip, then ask what that temptation tells you. You can apply both questions to the real project you used for the Decision Memo exercise.